**Q: I want Claude Opus 5 to think harder. I assumed the setting belongs with `thinking`, since it controls thinking. Right?**

That's the gotcha. The `effort` parameter does control how much Claude Opus 5 thinks, but it goes inside `output_config`, not next to the thinking block. The `thinking` parameter holds the adaptive type and the display option, while `output_config` holds the effort level. In the Python SDK:

```python
import anthropic

client = anthropic.Anthropic()

response = client.messages.create(
    model="claude-opus-5",
    max_tokens=16000,
    thinking={"type": "adaptive", "display": "summarized"},
    output_config={"effort": "xhigh"},
    messages=[{"role": "user", "content": "Plan a two-stop road trip."}],
)
```

Since `high` is the default level on Opus 5, thinking harder means choosing `xhigh` (extra high) or `max`.